Claude's 28 integrations with security and compliance tools, some of which were in preview or coming soon when Anthropic announced them, fall into several tool categories. Anthropic names four as examples: DLP (data loss prevention), SIEM (security information and event management), identity, and eDiscovery (electronic discovery). The four are introduced with the words "such as," so they are examples and not a complete list of the categories.